One status screen in a patent-search product shows three tables: Claude Managed Agents (beta) sessions, Message Batches jobs and available models. The developer wrote the "show more" logic for sessions first and copied it to the other two tables, which now never grow past their first rows.

The Claude API has two cursor schemes for paging through lists, and these tables span both:

| Endpoints | Request takes | Response returns |
|---|---|---|
| Most Managed Agents list endpoints | `page` | `next_page` |
| Message Batches, Models, several Admin API endpoints | `after_id` / `before_id` | `has_more`, `first_id`, `last_id` |

The copied logic looks for `next_page`, which Message Batches and Models do not use. Those two tables need their own code built on `after_id`/`before_id`. Some `page`-scheme endpoints also return a `has_more` boolean beside `next_page`, so each endpoint's reference page is the place to confirm its exact fields.